Platform decides how multi-turn MCP connector (beta) code copes with a remote MCP server whose tools change, which Claude Opus 5.6, Claude Sonnet 5.6, Claude Fable 5.2 and Claude Mythos 5.2 count as a history edit that can cause a 400. Pinning the tool list with `mcp-client-2026-09-15` is limited to the Claude API and Claude Models on Google Cloud (Anthropic managed). Elsewhere, the application has the affected thinking blocks dropped, provided the platform offers beta `thinking-binding-controls-2026-08-01`. With that beta, it sets `thinking.block_binding.prefix_mismatch_behavior: "drop_block"`.